**Q: ticket-deflector in Anthropic's small-business plugin: what are its known failure points?**

The skill ships with a gotchas reference file, `small-business/skills/ticket-deflector/reference/gotchas.md`, in the GitHub repository anthropics/knowledge-work-plugins. The file describes its contents as the "edge cases where this skill is most likely to go wrong," and it covers three of them. The first is matching the business owner's voice rather than using a generic "professional" tone in customer replies. The second is flagging data gaps inline, inside the draft, instead of at the end. The third is handling a customer who has multiple PayPal transactions. Each case comes with a short explanation of why it matters, a bad approach and a good one.